**Finding people who hold sensitive roles through a Claude Enterprise group**

To check whether the right people belong to groups that carry sensitive roles, an administrator of a Claude Enterprise organization compares Claude's group membership with the identity provider's roster. A group listing from the Admin API supplies three fields worth noting per group: `id`, `name`, and `role_ids`. The `role_ids` values show which groups deserve a closer look. The emails to compare come from paging through each such group's members, which is done with `GET /v1/organizations/rbac_groups/{rbac_group_id}/members`.